**Decision guide: which attribute of an Anthropic RBAC Group answers which question**

The `anthropic_beta_rbac_group` data source in the Anthropic Terraform provider returns read-only facts about an RBAC (role-based access control) Group. Some of its values are easy to misread, so the choices below pair a common need with the attribute that serves it.

*To identify a group unambiguously,* use `id`, the String that holds the ID of the RBAC Group. The `name` String is suitable as a label, but it is not uniqueness-enforced, which means a matching name does not prove that two references point to the same group.

*To find out where a group came from,* read the String `source_type`. When it is `"scim"`, the identity provider provisioned the group. When it is `"direct"`, the group was created directly, for example in the organization's admin settings. No other values are available.

*To decide whether a group has any roles,* inspect `role_ids`, the list of attached RBAC Role IDs, and check for `null` before drawing a conclusion. A `null` there signals that role data was temporarily unavailable, and it says nothing about whether roles are attached. Retry the read to distinguish that temporary state from an empty list. Logic that treats `null` and an empty list as equivalent could report a group as having no roles when the data simply did not arrive.